A logistics coordinator has a long table of shipment counts, one row per record, and wants a colored grid showing how totals vary across two dimensions at once. The data-visualization skill in Anthropic's Data Analyst plugin (GitHub repository anthropics/knowledge-work-plugins) has a heatmap pattern for this job. The data first has to be reshaped into a grid, so the pattern pivots it, summing the metric for each row and column pair. Seaborn then draws that grid on a 10×8 figure, printing each cell's value as a comma-separated whole number and labeling the color bar.

```python
import matplotlib.pyplot as plt
import seaborn as sns

fig, ax = plt.subplots(figsize=(10, 8))
pivot = df.pivot_table(index='row_dim', columns='col_dim', values='metric', aggfunc='sum')
sns.heatmap(pivot, annot=True, fmt=',.0f', cmap='YlOrRd',
            linewidths=0.5, ax=ax, cbar_kws={'label': 'Metric Value'})
```

The coordinator replaces `row_dim`, `col_dim` and `metric` with the table's own column names.